# FAQ: can I stop Claude Opus 5 and newer models from thinking? (Go SDK)

These answers cover thinking, Claude's internal reasoning before it replies, as configured through the Anthropic Go SDK.

**I never set `Thinking` on my Claude Opus 5.6 request. Is the model reasoning anyway?**
Yes. Claude Opus 5.6, Claude Sonnet 5.6 and Claude Opus 5.5 always think. An unset `Thinking` field is equivalent to sending the adaptive union, an `anthropic.ThinkingConfigParamUnion` with `OfAdaptive` set, under which Claude chooses when and how much to reason.

**What does the off switch look like, and where does it work?**

```go
Thinking: anthropic.ThinkingConfigParamUnion{OfDisabled: &anthropic.ThinkingConfigDisabledParam{}},
```

Claude Opus 5 accepts it when effort is `high` or lower, and answers with a 400 error when it is paired with `xhigh` or `max`. Claude Opus 5.6, Sonnet 5.6 and Opus 5.5 return a 400 whatever the effort.

**Could a small token budget do the job on those three models?**
No. `ThinkingConfigParamOfEnabled`, the fixed-budget helper, also produces a 400 there.

**Then how do I get less reasoning from them?**
Lower `Effort`, which lives under `OutputConfig`. On Opus 5.6, Sonnet 5.6 and Opus 5.5, effort is the control for thinking depth and stands in for disabling.

**Which effort applies if I set none?**
Those three models use `medium`. Claude Opus 5 uses `high`.

**Is Claude Opus 5 also "always on"?**
Its thinking is on by default, which is a weaker rule: omitting `Thinking` runs adaptive thinking, the same as sending the adaptive union, but it can still be disabled under the effort limit above. Opus 4.8 and Opus 4.7 behaved differently, since omitting the field on them meant no thinking.